`grid-writer` is the Write-holding worker in Anthropic's `diligence-grid` managed-agent template, and it produces three files:

```
./out/diligence-grid-<date>.csv
./out/diligence-grid-<date>_sources.csv
./out/diligence-grid-<date>-summary.md
```

The README advises connecting these outputs to a deal folder, Google Drive, an iManage workspace or a Box folder through the team's deploy pipeline. It says not to give `grid-writer` an MCP for uploading them, since a handoff to the team's own upload step is cleaner and keeps the Write tier isolated.